A physiotherapist writes her own clinic blog posts and is unsure how to arrange headings or where her main search term should go. The on-page checklist in the `/seo-audit` skill of Anthropic's Marketing plugin (repository anthropics/knowledge-work-plugins) sets out what it looks for on key pages such as recent blog posts. Each page should have exactly one H1 tag, the top-level heading, and it should include the primary keyword, a high-intent term tied directly to her service. The H2 and H3 subheadings should form a logical hierarchy and use secondary keywords, the supporting terms and variations, where natural. The primary keyword should appear in the first 100 words and be used naturally throughout the text, not over-stuffed. A post with two H1 tags would miss the one-per-page standard.